**Reference card: MCP tunnels on Claude Platform, what varies by API and what does not**

An MCP tunnel gives Claude a path to private Model Context Protocol (MCP) servers by connecting them to a Claude Platform workspace. Some properties of the feature differ between the two supporting APIs on the Claude API, while others belong to the feature as a whole.

| Property | Messages API | Claude Managed Agents |
| --- | --- | --- |
| Can use tunneled servers | Yes | Yes |
| Status | Research preview | Research preview |
| Models | All models | All models |
| Named for the required `mcp-client-*` beta headers | Yes | No |
| How a server is attached | URL in `mcp_servers`, through the MCP connector | Tunnel, **Subdomain** and **Path** selected in the Claude Console |

The first three rows match, so neither availability nor model coverage separates the two APIs. The header row does. The values `mcp-client-2026-11-21`, `mcp-client-2026-09-15` and `mcp-client-2025-11-20` are listed for the Messages API alone, and none of them names Managed Agents.

Data handling is stated once for the feature, with `/v1/tunnels` as the applicable endpoint:

| Program | Status |
| --- | --- |
| Zero data retention (ZDR) | Not eligible |
| HIPAA | Not eligible |

The HIPAA row has a direct consequence for planning. If an application is required to be HIPAA eligible, MCP tunnels cannot be counted on to supply that eligibility, because the feature itself lacks it.

Two cautions go with the card. As a research preview, the feature carries no uptime, support or continuity commitment and may be modified or discontinued at any time. Tunnels created through the Console are also unavailable as connectors in claude.ai, which needs a separate MCP tunnel in Claude Enterprise.